**`client.beta.files.list` pagination in the Anthropic Ruby SDK**

`client.beta.files.list` lists files through the beta Files resource of the Anthropic Ruby SDK. Since version 1.67.0 (2026-08-27) it returns an `Anthropic::Internal::PageCursor`, which exposes `data` and `next_page_`, and it paginates with the `page:` and `ids:` arguments. Earlier versions returned an `Anthropic::Internal::Page` with `data`, `has_more`, `first_id` and `last_id`, and took `before_id:` and `after_id:`. The `auto_paging_each` method did not change.

```ruby
page = client.beta.files.list  # Anthropic::Internal::PageCursor
page.data
page.next_page_
```